**Comparison: session changes marked for VS Code and general session changes in Claude Code**

Between versions 2.1.33 and 2.1.47, Anthropic's Claude Code changed how sessions are found, named and reviewed. Some changes were specific to VS Code, and others carried no such label.

| Task | VS Code changes | General changes |
|---|---|---|
| Finding a past session | 2.1.33 added git branch and message count to the session picker, with search by branch name | 2.1.47 raised the resume picker's initial session count from 10 to 50 |
| Reaching claude.ai sessions | 2.1.33 added remote sessions for OAuth users | None listed here |
| Naming a session | None listed here | 2.1.41 and 2.1.47 changed `/rename` |

The remote session support in VS Code has a condition: it is for OAuth users, who can browse sessions from claude.ai and resume them.

The `/rename` command improved in two stages. In 2.1.41 it learned to generate a session name from the conversation context when called without arguments. In 2.1.47 it began updating the terminal tab title by default.

Plan review saw a VS Code improvement in 2.1.47. The plan preview auto-updates as Claude iterates, enables commenting only once the plan is ready for review, and remains open after a rejection so that Claude can revise.

One housekeeping change in 2.1.47 concerned files on disk. Config backup files, formerly written to the root of the home directory, moved to `~/.claude/backups/` to cut down clutter there.